# Capping the spend of one long turn

One assistant turn can cost several requests under Resumable Messages (beta): the Claude API can pause a long response, return a resumption token, and pause again after you resume. Each request it serves is billed, retries included, so a turn needs a budget. This Python sketch for `claude-opus-5-6` expresses the budget as a request count. The value 5 is this example's choice.

```python
import anthropic

client = anthropic.Anthropic()
user = {"role": "user", "content": "Write a long handbook on beekeeping."}
blocks = []
setting = {"type": "enabled"}

for _ in range(5):
    messages = [user]
    if blocks:
        messages.append({"role": "assistant", "content": blocks})

    with client.beta.messages.stream(
        model="claude-opus-5-6",
        max_tokens=32768,
        messages=messages,
        resumption=setting,
        betas=["resumption-2026-10-08"],
    ) as stream:
        response = stream.get_final_message()

    resumption = None
    if details := response.stop_details:
        match details.type:
            case "max_tokens" | "server_timeout" | "pause_turn":
                resumption = details.resumption

    if not (resumption and resumption.type == "available"):
        break

    blocks.extend(response.content)
    setting = {"type": "enabled", "token": resumption.token}
```

The loop continues only while the resumption type is `available`, and it looks for that value under three stop types: `max_tokens`, `server_timeout` and `pause_turn`. All complete blocks accumulate in `blocks`, so the turn has a single `assistant` message however often it pauses. While `blocks` is empty, `messages` stays as it was. Each pass replaces the token with the newest one and keeps the model and `max_tokens` the same, since only permitted fields may differ between requests.

After the loop, inspect `stop_reason`, because the turn may be unfinished if the budget ran out or no token came. The sketch has no retry logic. If you add some, count retries against the budget, and remember that a retry can rerun server tools.